An infrastructure engineer at a fitness-coaching app names every CloudFormation stack by a house convention. Deploying the bucket template from the Claude Console, he replaces the stack name in the command, and the deploy halts immediately with an error mentioning `Fn::Select`.

He is setting up customer-owned storage for Enterprise Frontier Safeguards (EFS, in beta), which holds a workspace's Sealed Safety Data in an Amazon S3 bucket in his own account. The `Fn::Select` failure means that the stack's name doesn't match the `RoleDigest` value. The deploy changed nothing, so there is no damage to repair. He copies the command from the **Connect storage** dialog and runs it without edits, stack name included.

One case is handled differently. If the error appeared while he was updating a stack that has another name, he should leave that stack as it stands and contact his Anthropic account team.